**What the estimator is asked after a part is modeled**

Three kinds of item become questions for the estimator: inferred datums, assumptions that change the operation list, and tolerances tighter than the plant has demonstrated on the process. Alongside them comes the plant's proposed way to make the part, by machine class from the Plant context. It shows which faces each setup reaches, a fixture note, which features each operation cuts, and outside processes as separate operations, each assumption placed on the operation it belongs to. Savings ideas stay internal in `cost_down_proposals`, never reaching the customer. Together these finish the drawing-based C2 build in Claude for Manufacturing's rfq-to-quote skill.